Claude Startups is a program whose member benefits were expanded in an entry on Anthropic's Claude changelog dated October 6, 2026. The entry, titled "Claude Startups expands member benefits," names four things that members can get: a free year of the Claude Team plan, API credit, partner offers, and office hours. It is tagged with two account types, Team and API. A later update, dated October 13, 2026, said the current cohort was full.